**I've handled a lot of government software procurement. My understanding is that Anthropic's GSA agreement for Claude has no spending floor and agencies can just pay for what they use. Have I got that right?**

You have. Under the agreement with the General Services Administration (GSA) that Anthropic announced on October 27, 2026, government agencies aren't bound by a minimum spend commitment, and they can pay for the Claude usage they consume. Anthropic said this lets agencies start without a large upfront commitment. The same agreement gave agencies 40% off Claude Enterprise, Claude for Government, and the Claude API.